**`CronCreate` in the TypeScript Agent SDK**

`CronCreate` schedules a prompt to run on a cron schedule. The `cron` string uses five fields and is interpreted in local time. Both `cron` and `prompt` are required. Jobs are session-scoped by default. With `recurring` set to `false`, the job fires once, at the next match of the schedule.

```typescript
type CronCreateInput = {
  cron: string;
  prompt: string;
  recurring?: boolean;
  durable?: boolean;
};
```